**Q: My DELETE call to the Zoom REST API came back as 204 with an empty body. I'm assuming that still counts as success?**

It does. The common-errors reference in the partner-built Zoom plugin (in Anthropic's `knowledge-work-plugins` repository) lists `204 No Content` as a success status: the request succeeded and there is no body, which is common for UPDATE and DELETE operations. The reference gives two other success statuses for the Zoom REST API. With `200 OK`, the request succeeded and you parse the response body. With `201 Created`, a resource was created, and you check the `Location` header to find the URL of the new resource.